The private offer prompt is part of sign-up for Claude Platform on AWS. On the **Claude Platform on AWS** service page, the AWS Console looks for any private offer associated with your account, and it then asks you to accept that offer in AWS Marketplace. Anything you use before accepting can't have the discount applied afterward. Questions about what the offer contains go to your Anthropic account representative, who is the contact for its terms.